**I'm drafting a purchase request for a new Claude Enterprise contract and need to choose between Standard and Premium seats. Which should I list?**

Neither one, because Standard and Premium seats can no longer be bought on a new Enterprise contract. They are legacy seat types that belong to the older seat-based plans, and only organizations provisioned with them before the transition to usage-based billing still have them. Those plans are themselves due to transition at their next contract renewal. A new contract uses the single Enterprise seat, with a seat fee for access and usage billed separately, so write your request around that model.